**The file loads on my laptop, yet verification fails**

A verification file can load perfectly through `curl` on a publisher's laptop and still be unusable for login. The laptop and the verifier sit on different networks: the hosted MCP Registry (in preview) makes its request from Google Cloud addresses, where edge rules aimed at non-browser clients or an unreachable `AAAA` record may break it. Success from one's own machine is therefore no proof of reachability, and repeating the request from a different network is a better test. This applies to MCP Registry HTTP verification, in which `mcp-publisher login http` depends on the `/.well-known/mcp-registry-auth` endpoint.